**Am I right that Deloitte's Opus-based exposure product only finds issues and leaves fixing to us?**

No. Deloitte's Continuous Threat Exposure Management (CTEM), built on Deloitte Ascend, runs discovery, validation, prioritization and remediation as one workflow. It also includes countermeasure design when no patch exists. Anthropic's May 21, 2026 article said that Claude Opus's code reasoning and automated stability testing give teams the confidence to remediate in hours rather than days or weeks. Adnan Amjad, partner and US Cyber leader at Deloitte, said, "CTEM built on Ascend exists to help reduce decision latency in vulnerability remediation."